**The simple-prompt pitfall in Claude's vision capabilities**

The simple-prompt pitfall is the habit of sending Claude an image with only a bare question. The Claude Academy course "Claude with Amazon Bedrock" warns against it and shows an example. For a photo containing 12 marbles, Claude answered "I count 13 marbles in this image", which was wrong. When Claude was instead given a prompt that spelled out a step-by-step counting method, its reply was the correct "I count 12 marbles in this image".